Searching the Protein Data Bank by UniProt accession Q9NZQ7 turns up further public PD-L1 structures: the two-domain ectodomain, dimers induced by small molecules, and additional antibody complexes. These can be supplied to Claude by anyone wanting a wider set, but a first binder design run needs no more than four or five entries. That guidance is from the README of the Binder Gauntlet sample in the anthropics/life-sciences GitHub repository.